Slow, token-hungry multi-tool workflows and large tool catalogs each have a matching Claude API feature. To cut latency and token usage, Claude can call tools from inside code execution, which is programmatic tool calling. To find and load tools on demand from a big catalog, Claude uses the tool search tool. The pair debuted in beta on November 24, 2025, and requests could use them without a beta header from February 17, 2026.